**What are the exact tool names for projects and branches in the Neon connector for Claude?**

The Neon connector's listing in the Claude marketplace includes four tools named for projects: `create_project`, `delete_project`, `describe_project` and `list_projects`. Four more are named for branches: `create_branch`, `delete_branch`, `describe_branch` and `list_branch_computes`. The list also contains `list_organizations` and `get_connection_string`. In normal use you give Claude natural language commands for managing Neon projects. Two of these tools are named for deletion, and the listing's advice to always review and authorize actions before execution applies to them as it does to the rest.